The Long-Horizon Coding Agent Demo, an archived Anthropic repository, sets naming conventions by language. Python uses snake_case for functions and variables and PascalCase for classes. TypeScript/React uses PascalCase for components and camelCase for functions. Its ONBOARDING.md guide lists three Git branch names: `agent-runtime` for the generated app, `issue-N` for alternative per-issue branches, and `kb/improved-harness` as the active branch of the harness, the system that runs the agent.